Which models count as the current ones to upgrade to? A product manager for a gardening advice app put that to her developer before budgeting the next quarter, and he had been answering from memory, unsure of the version numbers.

Anthropic's migration guides on Claude Platform give him a reliable list. They cover moves from previous Claude versions to the latest Claude models, and they name five:

- Claude Fable 5.2
- Claude Mythos 5.2
- Claude Opus 5.6
- Claude Sonnet 5.6
- Claude Haiku 5.5

The version numbers differ across the list: 5.2 for Fable and Mythos, 5.6 for Opus and Sonnet, and 5.5 for Haiku. The five models map to four guides, because Claude Fable 5.2 and Claude Mythos 5.2 share one. To choose among them for the gardening app, he can review the performance comparisons in the Models overview.